**Sentry connector (Claude marketplace)**

The Sentry connector is an entry in the Claude marketplace on claude.com, where it appears with an "Add to Claude" option. Its listing carries the tagline "Search, query, and debug errors intelligently" and states the connector's aim as accessing Sentry context to debug applications faster. In practice, that context includes Sentry Issue and Error details and project information, which the connector makes available to Claude.